Something must judge a user turn as hard before Claude can be given extra depth for it. An application that already knows the task type behind each request can decide from that. One that lacks this knowledge can add a classifier, accepting that the classifier costs money to run and will sometimes misjudge. Since both effects eat into the benefit, results on the eval determine whether the scheme pays off. This decision drives varying effort between user turns, done on the Claude API with per-message effort where it is accepted.